**Failure versus absence: two CI signals compared through INC-2005**

The On-Call Kit's incident thread INC-2005, a fictional test fixture in the anthropics/oncall-kit repository, turns on the difference between two things a CI team can watch. One is whether tests fail. The other is whether tests run at all, measured by the executed-test count, the number of tests that actually executed.

| | Failure signal | Executed-test count |
|---|---|---|
| Question it answers | Did a test that ran fail? | How many tests ran? |
| State in the fictional team | Alerted on | No alert; tracking proposed and put on a wishlist |
| Behavior during the incident | Green the whole time | Dropped 9% |
| Effect | No alert, no page | Confirmed the gap once someone checked it |

An over-matching skip-filter change caused the incident by removing tests from runs. A skipped test cannot fail, so failure-based alerting had nothing to report, and the gap lasted three days until an engineer noticed that a deliberately broken test had not run. When the character Dan Kovac asks why nobody was paged, Priya Shah explains that the team alerts on failures and not on absence, and suggests tracking executed-count as the remedy. Reverting the filter change brought the count back.

The lesson Shah records in the thread combines both columns of the table: "a green pipeline with a shrinking executed-test set is a coverage incident, not a quiet day."